A flower delivery service made its order agent ask before acting, yet brand-new sessions from the holiday-rush script skip the question. That script supplies its own, shorter set of tools whenever it starts a session.

On Amazon Bedrock, where Claude Managed Agents is in beta, updating an agent's permission policy to `always_ask` misses two kinds of new session: one that names an older agent version, and one that overrides the agent's tools. The script is the second kind. An override replaces the agent's tools, so the policy saved on the agent doesn't carry over.

The override needs its own copy of `{"type": "always_ask"}`, both on the toolset's `default_config.permission_policy` (Java, PHP: `defaultConfig.permissionPolicy`; C#, Go: `DefaultConfig.PermissionPolicy`) and on each `configs` (C#, Go: `Configs`) entry that names another policy. The developer should also look for any launcher still naming an older version.